An experienced machine learning engineer reads ahead in an exercise and thinks she can split the agent up differently from the written path. She expects to be told to stick to the instructions.

The StockPilot workshop in anthropics/cwc-workshops directs Claude Code otherwise. Its `.claude/CLAUDE.md` states: "The README's table is one valid answer, not the only one." When a learner proposes a different decomposition of the inventory agent, Claude Code is to engage with it on the merits by tracing what the evals would say.

Two outcomes follow. If her idea would work, Claude Code should say so and help her try it. If it would not, Claude Code should explain why, and replying only "the README says..." is ruled out. She can describe her alternative plainly and expect reasoning tied to the workshop's 12 eval tasks.